# Design note: installing `mcp-publisher` in a GitHub Actions workflow

`mcp-publisher` is the command-line tool that publishes Model Context Protocol (MCP) servers to the MCP Registry (currently in preview). The example GitHub Actions workflows install it according to three decisions.

**A fixed release.** The job-level variable `MCP_PUBLISHER_VERSION`, set to `v1.8.1` in the examples, selects the release. An upgrade is a deliberate edit of that value to the intended release tag. The `releases/latest` URL is mutable, and workflows should not go back to it.

**An archive name derived from the runner.** `os` is the output of `uname -s` in lowercase. `arch` is the output of `uname -m`, with `x86_64` rewritten to `amd64` and `aarch64` to `arm64`. The archive and its Sigstore bundle, the `.sigstore.json` file used for verification, are fetched from the same release.

**Verification before extraction.** The cosign tool, installed through `sigstore/cosign-installer` pinned to a commit SHA (v4.1.2), checks the archive before `tar` opens it.

```yaml
      - name: Install cosign
        uses: sigstore/cosign-installer@6f9f17788090df1f26f669e9d70d6ae9567deba6 # v4.1.2

      - name: Download and verify mcp-publisher
        run: |
          set -euo pipefail
          os="$(uname -s | tr '[:upper:]' '[:lower:]')"
          arch="$(uname -m | sed 's/x86_64/amd64/;s/aarch64/arm64/')"
          archive="mcp-publisher_${os}_${arch}.tar.gz"
          base_url="https://github.com/modelcontextprotocol/registry/releases/download/${MCP_PUBLISHER_VERSION}"

          curl --fail --location --silent --show-error --output "$archive" "$base_url/$archive"
          curl --fail --location --silent --show-error --output "$archive.sigstore.json" "$base_url/$archive.sigstore.json"
          cosign verify-blob \
            --bundle "$archive.sigstore.json" \
            --certificate-identity "https://github.com/modelcontextprotocol/registry/.github/workflows/release.yml@refs/tags/${MCP_PUBLISHER_VERSION}" \
            --certificate-oidc-issuer "https://token.actions.githubusercontent.com" \
            "$archive"
          tar xzf "$archive" mcp-publisher
          rm -f "$archive" "$archive.sigstore.json"
```

`MCP_PUBLISHER_VERSION` appears in both the download URL and the certificate identity, so one edit updates the two together.